If a request for a Zoom AI Companion meeting summary runs into permission issues, the fix suggested is to make the app admin-managed. The underlying reason is that the summary endpoint calls for an admin role, so a standard user may be unable to reach it. Both points are listed as important notes in the AI Companion Integration guide of the partner-built Zoom plugin for Claude.